Dele, a freelance developer, has a Python file that exposes a client's booking data as tools for a language model. The program needs an API key and a debug switch when it starts, and he wants the test script to launch it for him.

The mcp-builder skill in Anthropic's anthropics/skills repository includes `scripts/evaluation.py`, and under the stdio transport that script starts the MCP server itself. Three stdio options tell it how:

- `-c`/`--command` is the command that runs the server, such as `python` or `node`.
- `-a`/`--args` holds arguments for that command, such as `server.py`.
- `-e`/`--env` passes environment variables in `KEY=VALUE` format.

```bash
python scripts/evaluation.py \
  -t stdio \
  -c python \
  -a my_mcp_server.py \
  -e API_KEY=abc123 \
  -e DEBUG=true \
  evaluation.xml
```

Dele should not start the server by hand, because the script manages that process.